**Q: This seems odd, but are the registration questions for a Zoom event really read through the ticket types scope?**

They are. The Zoom classic OAuth scopes `zoom_events_ticket_types:read` and `zoom_events_ticket_types:read:admin` are described as "View all event ticket types", and registration questions are part of what they cover. According to the classic scopes reference in the Zoom plugin of Anthropic's knowledge-work-plugins repository, each is associated with three Zoom Events APIs: List ticket types, List registration questions for ticket type, and List registration questions for an event. Questions at both levels, per ticket type and per event, are on the list for either scope.